**Q: I gave the tunnel client `HTTPS_PROXY=https://proxy.example.corp:3128` in our Claude Enterprise MCP tunnel Helm values. Is that all a forward proxy takes?**

A: Two corrections. The address starts with `http://`, and the setup component needs the variable as well as the tunnel client:

```yaml
setup:
  extraEnv:
    - {name: HTTPS_PROXY, value: "http://proxy.example.corp:3128"}
tunnel:
  client:
    extraEnv:
      - {name: HTTPS_PROXY, value: "http://proxy.example.corp:3128"}
```

Merge this into `values.yaml` by reusing keys that already exist. For example, `client` goes under the `tunnel` key that holds your ID and domain.

Don't set `HTTP_PROXY`. You can also do without `NO_PROXY`, since only connections to Anthropic use the forward proxy. Keep credentials out of the address. None of this applies to a network without a forward proxy.